**Q: Are thinking blocks interchangeable between Claude Fable 5.1 and Claude Fable 5.2? I figured same family, same format.**

Compatibility runs in one direction only. Claude Fable 5.2 reads the thinking blocks, which hold the model's earlier reasoning, that Claude Fable 5.1 produced. A conversation that moves from `claude-fable-5-1` onto `claude-fable-5-2` therefore keeps its earlier reasoning.

The reverse fails: Claude Fable 5.1 can't read Claude Fable 5.2's thinking blocks. If you roll a conversation back from `claude-fable-5-2` to `claude-fable-5-1`, the API drops the blocks Claude Fable 5.1 can't read. The request succeeds without an error, and Claude Fable 5.1 continues without that reasoning.